Two hours is how long a co-browsing token lasts in the example server from the Zoom plugin's customer support guide in anthropics/knowledge-work-plugins. The issue time `iat` is measured in seconds, so the expiry is computed by adding two hours' worth of seconds:

```javascript
const exp = iat + 60 * 60 * 2; // 2 hours
```

This Zoom Cobrowse SDK token is a JWT (JSON Web Token) that the server signs with HS256, using the secret held in `process.env.ZOOM_SDK_SECRET`. The signature is produced by the `jsrsasign` library through its `KJUR.jws.JWS.sign` function.